Permission to use one tool of a connector has its own row shape in the list that the Admin API returns from `GET /v1/organizations/rbac_roles/{rbac_role_id}/permissions` for a Claude Enterprise custom role:

```json
{"type": "rbac_role_permission", "resource": {"type": "connector_tool", "connector_id": "mcpsrv_01WxYzAbCdEfGhIjKlMnOp", "tool_name": "search_tickets"}, "action": "use"}
```

Here the role may use `search_tickets` on the connector `mcpsrv_01WxYzAbCdEfGhIjKlMnOp`. A script that collects tool-level grants can pick out rows of this kind by checking for the resource type `connector_tool`.